**Q: I keep the books for a GmbH. Which ledger data can Claude actually get at through Legistry?**

With the Legistry connector, Claude can view six kinds of bookkeeping data: accounts (Konten), account sheets (Kontoblätter), item lists (Postenlisten), open items (offene Posten), bank accounts (Bankkonten) and payments (Zahlungen). Beyond viewing, it can record payments from bank statements (Kontoauszüge). That recording is a booking only, since Legistry does not carry out bank transfers. A typical request would be to pull up an account sheet, check which items remain open, and then book a payment shown on the latest statement, which Claude does after asking your permission.